**Client tool definition: `name`, `description`, `input_schema`**

Each client tool in the Claude API `tools` array has a `name`, an optional but strongly recommended `description`, and an `input_schema`. The `input_schema` is a JSON schema for the `input` that the model produces in `tool_use` output content blocks.

```json
{
  "name": "get_stock_price",
  "description": "Get the current stock price for a given ticker symbol.",
  "input_schema": {
    "type": "object",
    "properties": {"ticker": {"type": "string"}},
    "required": ["ticker"]
  }
}
```